**DNS services that the startup checks probe, with their addresses**

NodeLocal DNSCache, LocalDNS on Azure Kubernetes Service (AKS) and three cloud DNS services have fixed addresses in the startup checks of self-hosted Claude Managed Agents on Kubernetes. In `closed` and `gateway` egress modes, a sandbox starts only if it can't connect to any of them on TCP port 53:

- NodeLocal DNSCache: `169.254.20.10`
- LocalDNS on AKS: `169.254.10.10`, `169.254.10.11`
- Azure's DNS: `168.63.129.16`
- Google Cloud's DNS: `169.254.169.254`
- Amazon VPC's DNS: `169.254.169.253`, `fd00:ec2::253`